**Can we drop any EDR agent into the Claude Cowork VM, or only certain brands?**

Only approved ones. For the endpoint detection and response (EDR) integration, in beta for Team and Enterprise plans, Claude Desktop installs a sensor package in the local Cowork virtual machine only when it carries a signature from an approved vendor's key. These vendors are approved:

- AIR
- CrowdStrike
- Evoke Security
- Kontext
- Neo
- Netzilo
- Palo Alto Networks
- Pluto Security
- SentinelOne
- Tanium
- Upwind
- Zscaler

A vendor missing from this list can apply to join the integration.